`access_token` is the credential a Google Cloud workload uses to call the Claude API under Workload Identity Federation. It starts with `sk-ant-oat01-` and arrives with `expires_in`, a lifetime in seconds. The workload obtains it at `POST /v1/oauth/token` by presenting a different credential: the Google identity token from the metadata server, which expires after roughly 1 hour.